**What does the action type mean, and which value do I use?**

*Hi all! I've got my Create Action URL request to the Claude API nearly assembled, but I'm stuck on the `action` part. I'd like the person behind the profile to enroll. What value says that?*

Send `{"type": "enroll_end_user"}` as the value of `action`. That object is a `BetaUserProfileEnrollEndUserAction`, and it is the documented action for the beta Create Action URL endpoint, `POST /v1/user_profiles/{user_profile_id}/action_urls`. With it, the end user that the profile represents enrolls in a program.

```json
{"action": {"type": "enroll_end_user"}}
```

The `action` parameter describes what the person who opens the link does. The endpoint responds with a URL, and you give that URL to the profile's end customer, whom it sends to the Verification Portal.